**An invalid `allowedPluginMarketplaces` entry during a move**

`allowedPluginMarketplaces` holds the plugin marketplace entries, each pointing to a catalog of Claude plugins, that Claude Desktop on 3P fetches. If Claude Desktop drops one of these entries as invalid while a marketplace is being moved to a new source with `expectedName`, the move waits. Plugins already installed from the old source keep loading in the meantime. The situation lasts until the administrator fixes the entry.